# Briefing: Cobrowse distribution guidance in the Zoom plugin for Claude

**What the plugin is.** The Zoom plugin is a Claude plugin for planning, building and debugging Zoom integrations. It is partner-built and sits under `partner-built/zoom-plugin` in the GitHub repository `anthropics/knowledge-work-plugins`. Its README says that it helps choose the right Zoom surface, shape implementations, debug failures and route into the right Zoom references. It is installed as a local Claude plugin, with its manifest at `.claude-plugin/plugin.json`.

**Where Cobrowse fits.** One of the plugin's skills, in `skills/cobrowse-sdk`, deals with the Zoom Cobrowse SDK. A short file in that skill, `concepts/distribution-methods.md`, explains how Cobrowse can be distributed.

**What the skill says is supported.** In the skill's words, "Zoom Cobrowse supports CDN and npm-based integrations, depending on your architecture." A CDN is a content delivery network, and npm is the package manager for JavaScript. A team adopting Cobrowse therefore has two routes, and the application's architecture governs which one fits.

**How the skill says to choose.** Three considerations decide between the CDN route and the npm route. One is the set of limits imposed by deployment and by CSP (Content Security Policy, the rules that tell a browser which origins a page may load content from). Another is whether the team hosts its own agent experience. The remaining one is the amount of UI control that the team needs.

**In practice.** A developer weighing the two routes would, following the skill, settle those three points about the project and pick the distribution method on that basis. The file links to "Get Started" and "Features (official)" for further reading.